**Q: People keep mentioning "MCP" in AI discussions. Is it some proprietary Claude feature?**

No. MCP stands for Model Context Protocol, and it is an open-source standard. Its purpose is to connect AI applications to external systems, meaning things that live outside the AI application itself, such as files, databases and search engines. Claude supports MCP, but so does ChatGPT, so it isn't tied to a single assistant or locked inside one product. When you see someone say their app "speaks MCP," they mean it follows this shared, open standard for linking an AI application to outside data and tools.